**Q: Help! Our Claude Tag allow entry covered GET, HEAD and OPTIONS. I updated it with `methods: ["POST"]` to permit one more verb, and the other three vanished. Is that a bug?**

That's the intended behavior. In the Claude Tag API (beta, Claude Enterprise organizations only), each list that an update sends inside a domain entry's `match`, such as `ports`, `methods`, or `path_patterns`, replaces the stored list entirely. Nothing is merged. To get all four methods, send all four, as in this Python SDK call:

```python
import anthropic

client = anthropic.Anthropic()

domain = client.beta.organization.claude_tag.bundles.domains.update(
    "apr_01Tk7mWb4XcQ9dF2yLs8Vn3e",
    bundle_id="capp_011CZkZjLP1cWxj5EtMmdgbq",
    match={"methods": ["GET", "HEAD", "OPTIONS", "POST"]},
)
```

Lists that you leave out of the request, here `ports` and `path_patterns`, keep their stored values.